**Is dark mode optional for an MCP App?**

*We've got a white background and dark gray text hardcoded as hex values. I assumed we could ship light-only in Claude and add a dark theme later if people ask.*

Dark mode isn't optional. All views of an MCP App, an interactive interface that appears in a Claude conversation, must support both light and dark themes.

The hardcoded hex values need to go, because the rule is to never hardcode colors. Replace them with the host's style tokens, the style values that Claude provides to your app. They adapt automatically to the theme, so your background and text follow it. After the switch, test both modes, and do it for every view of the app rather than the main one alone.